An auction house's cataloging tool needs three different things from `claude-opus-5-6`: lot descriptions in the house voice, a buyer's premium calculated the same way every time, and silver hallmarks matched to their makers. The developer wrote all of it as paragraphs in one prompt, fee arithmetic and hallmark list included.

Agent Skills suits this mix. A Skill is a directory on a filesystem, and each kind of content in it has its own strength. Markdown instructions give Claude flexible guidance, which fits the writing voice, so that goes in `SKILL.md`, the Skill's main instruction file. Executable code gives reliability, so the premium formula becomes a script that Claude runs through bash. Reference resources serve factual lookup, so the hallmark table becomes its own file, read when a task calls for it. Sorting the prompt's contents by those three strengths gives the developer the directory's shape.